At the start of a new dispute, a case manager has to get a sense of the collected data before review begins. He wants to look through the files, run some searches and see which email domains turn up, and he asks whether Claude can help with that early stage.

The Epiq Discover listing in the Claude marketplace, a set of tools for the Epiq Discover eDiscovery platform, names capabilities for these tasks. For projects, the tools can list them, create them and give an overview. Data Hub files can be browsed, managed and deleted. Search comes in two forms, ad-hoc and saved. The tools also cover reports, Early Data Assessment, and email-domain analysis and flagging. Two of these actions carry a condition: `create_project` and `delete_file` are classed as destructive tools and require human approval.